Model support for dreams, the research preview memory-curation jobs of Claude Managed Agents on the Claude API, spans four families:

- **Fable:** Claude Fable 5.2, Claude Fable 5.1 and Claude Fable 5
- **Opus:** Claude Opus 5.6, Claude Opus 5.5, Claude Opus 5, Claude Opus 4.8 and Claude Opus 4.7
- **Sonnet:** Claude Sonnet 5.6, Claude Sonnet 5.5, Claude Sonnet 5 and Claude Sonnet 4.6
- **Haiku:** Claude Haiku 5.5

A dream reads a memory store and past session transcripts and writes a new, reorganized store, using the model selected when the dream is created.